**Turning a chat reply into allow or deny**

A reply such as `no abcde` should settle a Claude Code permission prompt without appearing in the conversation as a chat message. The channel's TypeScript inbound handler maps a word starting with `y` to `'allow'` and the other matched words to `'deny'`, sends the result, and exits early. With `m` holding the word and the ID captured from the reply:

```ts
await mcp.notification({
  method: 'notifications/claude/channel/permission',
  params: {
    request_id: m[2].toLowerCase(),
    behavior: m[1].toLowerCase().startsWith('y') ? 'allow' : 'deny',
  },
})
return  // handled as verdict, don't also forward as chat
```

This is the permission verdict notification of channels, a research preview that Team and Enterprise organizations turn on explicitly.